**Design note: an activity view for Claude code execution**

Our app sends Claude API requests with the code execution tool and shows users each sandbox step. The tool entry is `{"type": "code_execution_20250825", "name": "code_execution"}`. It needs no extra parameters. The `name` has to be `code_execution`, and `type` is what selects the version.

**Pairing.** File operations arrive as `server_tool_use` blocks named `text_editor_code_execution`, each followed by a `text_editor_code_execution_tool_result`. We join the call's `id` to the result's `tool_use_id` and render one row per pair.

**Rendering.** The result's shape depends on `input.command`, so the view branches on the content type:

| Command | Other inputs | Result type | Result fields |
| --- | --- | --- | --- |
| `view` | `path` | `text_editor_code_execution_view_result` | `file_type`, `content`, `num_lines`, `start_line`, `total_lines` |
| `create` | `path`, `file_text` | `text_editor_code_execution_create_result` | `is_file_update` |
| `str_replace` | `path`, `old_str`, `new_str` | `text_editor_code_execution_str_replace_result` | `old_start`, `old_lines`, `new_start`, `new_lines`, `lines` |

For edits, `lines` is already in diff format and can be displayed directly.

**Downloads.** A create result has no `file_id`. File IDs appear in Bash results, for files left at the top level of `$OUTPUT_DIR`, the empty directory that each `bash_code_execution` call receives. A file written to some other path is still held in the container. Each create row therefore gets an export button, which sends a follow-up request that reuses the container by passing the earlier response's container `id` in the top-level `container` parameter and asks for the file to be copied into `$OUTPUT_DIR`. The returned `file_id` is then downloaded with the Files API.